`files-api-2025-04-14`, the older beta header of the Claude Files API, affects how a file's expiry is reported. Requests that send it get the expiry value, which the Anthropic Go SDK exposes as `ExpiresAt`, only when an expiry has been set on the file. Go code should call `client.Files` with no beta header instead, which takes SDK 1.65.0 or later.